**I've listed my project's stages and what each one costs for the audit exercise in the Claude Academy creative course. How do I bring AI into it? Do I compare a bunch of tools?**

Use just one. In the Production Lens Audit from Claude Academy's AI Fluency for Creative Work course, you take one specific AI tool and test it against your one specific project. Go through the project stage by stage, with the Time, Effort and Resources you named for each, and ask four questions. What does the tool lower? What does it raise? What does it shift? What does it introduce? All four belong in the map because the course holds that technology rarely just reduces constraints and usually rearranges them.